The Claude for Manufacturing plugin comes with four connectors: Autodesk Fusion, Infor, Microsoft 365, and Oracle NetSuite. Anthropic's Claude changelog lists them alongside the plugin's 17 skills. The plugin drafts quotes, quality reports, and supplier requests from a company's existing systems, and it is offered on the Team and Enterprise plans.